Listing or ending dynamic workflow runs (beta) on self-hosted Claude Managed Agents means executing a binary where the server is deployed. With Docker Compose, work in the directory containing `docker-compose.yml` and let `uname -m` choose `linux_amd64` or `linux_arm64`:

```bash
docker compose exec cma-server sh -ec '
  case "$(uname -m)" in x86_64) plat=linux_amd64 ;; aarch64) plat=linux_arm64 ;; esac
  exec "/opt/cma-server/bin/$plat/cma-server" sched -config /etc/cma-server/config.yaml runs'
```

With Kubernetes, prefix `kubectl -n cma-server exec deployment/cma-server --` to `/usr/local/bin/cma-server`. A server values file with `earlierNames: true` requires the earlier object names there.